**Letting Xcode start Claude Code when sideload flags are blocked**

An app such as Xcode passes an MCP server to Claude Code, and an organization's block on the `--mcp-config` flag can get in the way. The fix is to name that app's MCP server in `allowedMcpConfigFlagServers`, a managed setting. The VS Code extension keeps working without that step, because Claude Code accepts a `--mcp-config` made up entirely of in-process `type: "sdk"` entries. The block itself comes from the managed key `disableSideloadFlags`, available from Claude Code v2.1.193.